A `cd` and resume command lands on your clipboard, with no session opening, when you choose a session from an unrelated project in Claude Code. If that project's directory is gone, Claude Code resumes the session in the current directory, since the `cd` command would fail. Sessions from another worktree of the same repository resume in place, falling back to the current directory when the worktree no longer exists. Both behaviors belong to the session picker.